**The access question that verifies a Vercel connection**

This message checks the Claude Tag Vercel connection:

```text
@Claude what can you access from this channel?
```

Send it in a new thread, in a channel where the Vercel connector is on. Claude replies with a list of what it can access from that channel, and Vercel shows up in that list once the connector is live.